Marta's graph has an edge linking an astronaut to a mission and another linking the same astronaut to a place, yet her query about places tied to that mission comes back empty. The Claude Cookbook knowledge graph guide explains that a multi-hop question, one that chains facts from separate documents, relies on two earlier stages.

Extraction, run on `claude-haiku-5-5` in the guide, must have found both edges, for example person→mission in one document and person→location in another. Entity resolution, run on `claude-sonnet-5-5`, must then have unified the person nodes so those edges actually meet. If "Edwin Aldrin" and "Buzz Aldrin" remain separate nodes, the path breaks between them. Marta should first confirm that both edges exist, then check whether name variants were merged. Fragmented islands in the graph suggest variants that should have merged but didn't.